# Worked example: three plugin marketplace tasks with the Claude API

An administrator has three jobs involving plugin marketplaces, the places where Plugins live. Each job maps to one Claude API call.

**Job 1: test a candidate marketplace.** A colleague keeps a marketplace in a public GitHub repository and wants to know whether it would synchronize into claude.ai. The administrator calls Validate Plugin Marketplace Repository.

```
POST /v1/organizations/plugin_marketplaces/validate_repository
```

This call only checks the marketplace. It does not connect it and does not store it.

**Job 2: survey what already exists.** List Plugin Marketplaces gives the overview.

```
GET /v1/organizations/plugin_marketplaces
```

The newest marketplaces come first, and members' personal marketplaces appear along with the ones that the organization owns.

**Job 3: set a default for an organization marketplace.** The administrator picks one of the organization's own marketplaces and calls Update Plugin Marketplace with its ID in the path.

```
POST /v1/organizations/plugin_marketplaces/{marketplace_id}
```

This sets the marketplace's default installation setting. Suppose the marketplace holds three Plugins, and only one of them has a setting of its own. The other two receive the default as their organization-wide setting. If a fourth Plugin is added later without its own setting, it receives the default as well.

**A type to know.** These endpoints' reference also defines `PluginMarketplaceSource`, which has five possible values: `"directory"`, `"github"`, `"gitlab"`, `"manual"` and `"public_git"`. Code that handles this type has those five strings to account for.